**My sync job polls the Compliance API's remote sessions list and sets `created_at.gt` to the newest timestamp it has seen. That can't miss anything, right?**

It can. On `GET /v1/compliance/apps/sessions/remote`, a remote session (a Cowork session in an Anthropic-managed cloud environment) can join the list some time after its `created_at`, behind sessions that were already returned. A window that starts at your newest seen timestamp would skip it.

When polling with `created_at.gte` or `created_at.gt`, start each window well before the previous poll began, and deduplicate the results by `id`, since the overlap repeats sessions. Even an overlap does not cover every late-arriving session. To list those too, make a request that omits the time filters.